**Per-user collector settings through ID token claims**

Different users of the Office agents add-in can get different custom OpenTelemetry collectors in a direct provider deployment on Microsoft Office (Amazon Bedrock, Google Vertex AI, or a gateway). An administrator sends a Microsoft Graph PATCH to each user object, and the values appear in that user's ID token as the claims `extn.otlp_endpoint` (mapped to `otlp_endpoint`) and `extn.otlp_headers` (mapped to `otlp_headers`). They arrive as single-element arrays, and the add-in handles the unwrapping. Acquiring the token relies on Nested App Authentication, enabled by `entra_sso=1` in the manifest URL parameters. This method is the Azure Entra ID directory extension channel.